Two engineers building a recipe-planning app are tired of 403 errors when their scripts change member roles with an API key. One proposes flipping the Claude Console switch that makes the errors go away, and the other asks what it would cost them.

That switch is **Allow API keys to perform sensitive actions**, on the Console's Security page. Sensitive actions are Claude Admin API requests that can change who has access, weaken the organization's protections, or move its data. With the setting on, someone who finds a leaked API key can perform these actions too.

The exception exists for tools that can't send an access token and for automated jobs that have to manage admins. If the team's scripts fit neither case, they should send an access token with the `org:admin` scope. It's short-lived, which limits the harm if it leaks.